A security administrator at a freight logistics company finds that engineers keep pasting long-lived keys into routing scripts that call Claude through Amazon Bedrock. She wants those keys to stop working.

The keys are long-term bearer tokens, which AWS calls Amazon Bedrock API keys. They let software call Bedrock without signing requests. An administrator can stop IAM users from using them with an IAM policy that denies the call. One token works on both Amazon Bedrock endpoints, so denying a single action leaves the other endpoint open. Her policy needs two Deny statements:

| Endpoint | Action to deny | Condition key |
| --- | --- | --- |
| `bedrock-mantle` | `bedrock-mantle:CallWithBearerToken` | `bedrock-mantle:bearerTokenType` |
| `bedrock-runtime` | `bedrock:CallWithBearerToken` | `bedrock:bearerTokenType` |

The `bedrock-runtime` names use the prefix `bedrock:`. Each statement sets `Resource` to `*` and uses `StringEquals` to match its condition key against `LONG_TERM`.